**I assumed the Docusign plugin for Claude is only about getting a document sent out and executed. Is that all it's pitched as?**

No, the pitch is broader. According to its listing in the Claude marketplace, the Docusign plugin is meant to "Simplify contract management with intelligent automation powered by Docusign." The listing then says to "Go beyond simple execution to make complex agreement workflows effortless." Execution of an agreement is therefore presented as only part of the job, and the stated aim is handling more complex agreement workflows. These are the listing's own claims about the plugin, so words like "effortless" are its description of the goal.